**Decision guide: will Claude use my personal connectors here?**

In Claude Tag, a personal connector is a tool you added to your own claude.ai account, such as your email or calendar. If a task you request in a Slack channel needs such a tool, Claude can offer to use your connector. Whether it applies depends on who started the work and where.

| Situation in Slack | Are your personal connectors used? |
| :- | :- |
| You ask in a channel | Claude can use them when the task needs them, and it asks you before it starts |
| A colleague asks in a channel you share | No |
| A routine runs, or Claude starts other work on its own in a channel | No, the channel's own access is used |
| You ask in a group DM | Yes, after you allow it, and only for your own requests |
| You ask in a one-to-one DM with Claude | Yes, they apply on their own |

**Who made the request?** Your connectors are active only while Claude works on something you asked for yourself. A colleague's request neither uses nor controls them. If that colleague posts the same words you did, Claude can offer the connector on the colleague's own claude.ai account.

**Did anyone make a request?** Routines and other self-started work in a channel never draw on personal connectors. Such work depends on what the channel itself can access.

**Which kind of direct message is it?** A one-to-one DM runs on your own claude.ai account, which is why your connectors apply there automatically. In a group DM, Claude needs your permission first.